**Our cleanup job archives every idle Managed Agents session. Some of them have workflow runs in progress. Any risk there?**

There are two risks. While a workflow run is open on a Claude Managed Agents session, an archive or a delete might return a 400 even though the session's status is `idle`. And if an archive does succeed, it ends the run, so your job can cut off work that was still going.

A status check through `sessions.retrieve()` handles the short lag after an idle event, but it isn't enough for these sessions. Before calling `sessions.archive()` or `sessions.delete()`, either ask the agent to stop its runs or wait until each run has ended.